**Choosing a font for Code tab messages**

Five font choices exist for messages that a Claude Code mod styles in the Desktop app's Code tab (v2.1.329 or later): `sans`, `serif`, `mono`, `cursive`, and `code`, the last being the font the app uses for code. A different name makes `$.theme.set` reject the call. The choice goes into `fontFamily` as a one-item list, shown here in JavaScript:

```javascript
await $.theme.set({ style: { Heading: { fontFamily: ['code'] } } })
```

`fontFamily` is one of seven text properties in `style`, alongside `color`, `fontSize`, `fontWeight`, `italic`, `letterSpacing`, and `lineHeight`.